**Hiding thinking text from Ruby**

To get empty thinking blocks from the Claude Messages API in a Ruby program, set the thinking display value to `"omitted"`. The field's spelling depends on how the parameter is built. A plain hash has no underscore on the key:

```ruby
thinking = {type: "adaptive", display: "omitted"}
```

Code that uses the typed Ruby class has to add a trailing underscore, because the class calls the field `display_`. Both forms refer to the `display` field of the `thinking` object.